**Design note: HTTP backend for an async Claude API service in Python**

*Context.* Our service sends many Claude API requests concurrently from async Python code. It was first written against a release of the `anthropic` package older than 1.0, and we are upgrading it.

*Client class.* We use `anthropic.AsyncAnthropic`, the async client, in place of the synchronous `anthropic.Anthropic`.

*Backend options.* From version 1.0 onward the SDK is built on `httpx2`, and that is the backend an async client gets by default. An aiohttp backend is available as an alternative for high-concurrency async workloads, which describes ours.

*Decision.* We adopt aiohttp. It takes two changes: installing the extra `anthropic[aiohttp]`, and passing a `DefaultAioHttpClient` instance as `http_client`.

```python
from anthropic import AsyncAnthropic, DefaultAioHttpClient

async with AsyncAnthropic(http_client=DefaultAioHttpClient()) as client:
    ...
```

*Upgrade work.* Some older modules still construct `httpx.Client` objects, transports and limits for SDK clients. Under 1.0 and later, anything from the `httpx` package is either refused by the SDK or breaks when the request is sent. Modules that import the HTTP library for use with the SDK will switch to `import httpx2 as httpx`. Where a module needs only a timeout object, `anthropic.Timeout` is enough, because it is the same class as `httpx2.Timeout`.

*References for the team.* The remaining `httpx`-era changes are covered by the SDK's v1 migration guide, kept in the `anthropic-sdk-python` repository, and by the `/claude-api upgrade python` command.